Lucía makes tools for game developers and has an unfinished Claude Code slash command. She wants early users to try it while knowing that it is rough and likely to change.

The marketplace-considerations reference in the plugin-dev plugin's command-development skill gives a beta release template. The frontmatter, the YAML block at the top of the command file, marks the beta in its description, with v0.9.0 as the example version. The body warns that features may change, states the status, lists known limitations, and offers placeholder subcommands for reporting issues, suggesting features and joining the testers:

```markdown
---
description: Beta command (v0.9.0)
---

# 🧪 Beta Command

**This is a beta release**

Features may change based on feedback.

BETA STATUS:
- Version: 0.9.0
- Stability: Experimental
- Support: Limited
- Feedback: Encouraged

Known limitations:
- Performance not optimized
- Some edge cases not handled
- Documentation incomplete

Help improve this command:
- Report issues: /command report-issue
- Suggest features: /command suggest
- Join beta testers: /command join-beta
```